Letting a whole team draw on a single monthly amount is the purpose of a Claude feature for Enterprise accounts. The Claude changelog entry that introduced it is headed "A team can now share one monthly budget," and the feature is called pooled budgets. A pooled budget belongs to a group: the group gets one monthly amount, and its members share it.